Staying on a model older than version 5 does not always rule out offering customers Enterprise Frontier Safeguards (EFS), the beta feature that stores safety data in a bucket held by the company or the customer. On the Messages API, through the Claude API or Claude Models on Google Cloud (Anthropic managed), four Opus versions qualify: Claude Opus 4.5, 4.6, 4.7 and 4.8. One Sonnet version, Claude Sonnet 4.6, and one Haiku version, Claude Haiku 4.5, qualify too. Those six are the supported 4.x models.